**`fallbacks` parameter with the client-side refusal fallback middleware**

`fallbacks` is a Claude API request parameter whose entry shape the beta client-side refusal fallback middleware reuses for its own fallback list. The two can't be combined on one request. When the middleware handles a Create a Message request that sets `fallbacks`, the SDK raises an error, and it does so before anything is sent. When you use the middleware, put the entries in its list and leave `fallbacks` off the request.